A kitchen-appliance shop keeps its returns policy as a string in a Python app, not as a PDF. The shop's developer wants Claude's answers to quote that policy and to label every quote with a name that customers recognize.

A plain-text document block with citations enabled does this in the Claude API. A document block carries a document inside a message, and citations return quotes from it along with their locations:

```python
{
    "type": "document",
    "source": {
        "type": "text",
        "media_type": "text/plain",
        "data": returns_policy,
    },
    "title": "Returns policy",
    "citations": {"enabled": True},
}
```

The `data` field holds the policy's text as a string. The `title` value appears in each citation, which gives the app its label. Claude reads the title but can't cite it, so anything that should be quotable belongs in `data`. When a request holds more than one document block, each needs its own `citations` field.